A developer of a grocery-delivery support bot finds that one of the team's Claude API keys was pasted into a public code snippet. The traces in her observability platform show nothing unusual, but she isn't convinced.

Quiet traces don't settle the question. Delivery of OpenTelemetry spans, the steps recorded in a trace, is best effort, and a caller can omit a request's spans by turning off the sampled flag in its `traceparent` header.

The Usage and Cost Analytics API is the better check, because it also counts Claude API requests that have no spans. It typically counts them within 4 hours, so the latest activity may not show yet. She groups usage there by `api_key_id`, which tracks each Developer API key separately, and checks whether the exposed key shows more usage than the support bot would explain.